Three engineers at a freight-tracking company each keep a private PHP script that sets up their Claude assistant and the cloud environment it works in. The scripts have drifted apart, and nobody can say when the instructions last changed or who changed them.

For Claude Managed Agents (beta), the recommended practice is to define agents and environments as version-controlled files and sync them with the CLI command `ant apply`. An agent holds the model, system prompt and tools; an environment carries settings such as its type and networking. With both described in files in the repository, the team has one shared definition and a change history.

After editing a file, an engineer runs `ant apply` to sync it. The PHP application no longer creates these objects itself. It stores the agent ID and passes it to `$client->beta->sessions->create` whenever a shipment query needs a run.